**Rebuilding a Claude Tag path pattern from event history isn't possible**

A developer who wants the wording of a path pattern or path prefix can't get it from the Activity Feed, and the same goes for a secret. Claude Tag's credential events (`ccr_agent_proxy_credential_` names) and rule events (`ccr_agent_proxy_rule_` names) always leave these values out. For the current path text, read the domain entry or the credential with the Claude Tag API, a beta for Claude Enterprise organizations only. One exception applies: the paths of a read-only credential appear only in claude.ai.